**Q: I'm debugging a Claude Fable 5.2 conversation whose thinking blocks were generated under a different organization. The diagnosis header arrived but names no path. Am I parsing it wrong?**

Probably not. The `anthropic-thinking-prefix-mismatch` response header gives its detail (the kind of edit, the pattern and the changed path) only for thinking blocks that your own organization created. For any other block it carries the bare fact of the mismatch and nothing more.

To see what changed between requests, compare the consecutive bodies with `prefix_diff.py`, which needs only what was sent. The Messages API body field `input_transformations`, available with the beta header `thinking-binding-controls-2026-08-01`, gives each affected block's `path` and `reason`. Since the diagnosis header is unpublished and may change or stop without notice, don't build on it.